**The Campaign Monitor plugin is in the Claude marketplace, so Anthropic has verified that its tools work properly, right?**

No. The Claude marketplace listing for the Campaign Monitor plugin carries a warning that says otherwise: "Only use plugins from developers you trust." The reason given is that Anthropic does not control which tools developers make available. Anthropic also cannot verify that those tools will work as intended or that they won't change. Being listed is therefore not a guarantee from Anthropic about how the plugin's tools behave, and whether to add it rests on whether you trust its developer.